**The echo that comes before an approved custom tool starts**

Between approving a custom tool call and executing it there is one more step: the server has to echo the confirmation back. A client of a Claude Managed Agents session with async tools therefore parks the allowed call until that echo shows up, and only then runs its tool. The sequence begins with a tool-use event of any kind that needs an allow-or-deny decision from the client, which the event marks with `evaluated_permission` set to `ask`.